An urgent care manager hands Claude a visit note covering an exam, a blood draw, an ECG and an injection. He wants to know whether the codes for the claim will be looked up or simply recalled.

The procedure-coding skill in Anthropic's anthropics/healthcare repository handles this in Step 2, "Find each code with the lookup tools." In Step 1, Claude abstracts the note, meaning it lists each distinct billable service performed at the encounter. Step 2 then says: "For every item on your abstracted list, search before you commit."

Each service on the manager's note gets its own search. HCPCS Level II items (one letter plus four digits) go through `search_codes`. CPT items go through `cpt_search_codes` if a CPT lookup connector is available. Without that connector, Claude proposes CPT codes from its knowledge and states that they are pending verification against the user's licensed CPT reference.